Connectors are used to extend Claude. The Help Center article on them is titled "Use connectors to extend Claude," and a separate article, "Use enterprise search," covers enterprise search. Claude Academy lists both among the references on its "Set up and govern Claude" page, which gathers resources for admins who are setting up Claude in an organization.